`tool_use_id` on the `claude_code.tool` span, in Claude Code's OpenTelemetry traces (beta), holds the id of the model's `tool_use` block for that call. For a call from code in Code Mode, it holds an ID that Claude Code generates. The same value appears as `tool_use_id` on `tool_result` events, on `tool_decision` events and in hook payloads, so the span can be joined to those records. `gen_ai.tool.call.id` repeats the value under the OpenTelemetry GenAI semantic convention. The `claude_code.tool.execution` span carries both attributes as well.